**Q: I turned on GitHub analytics for Claude Code this morning and the dashboard only says "Data processing in progress." Did I break the setup?**

Probably you just need to wait. Contribution data, meaning the PRs and lines of code shipped with Claude Code assistance, typically appears within 24 hours after you enable it, and it updates daily from then on. The "Data processing in progress" message means you should check back in a few days. If the data still hasn't shown up by then, ask a GitHub admin to confirm that the Claude GitHub app is installed. This applies to contribution metrics, which are in public beta on Claude for Teams and Claude for Enterprise plans.